# Questions about sending an agent token together with a vault credential

These answers cover self-hosted Claude Managed Agents, where the server can sign an agent identity token, a short-lived JWT naming the agent, for MCP calls.

**My MCP server needs its vault credential and the agent's identity. How do I send both?**

Put `agent_token_header` on the MCP server entry instead of `auth`. The credential occupies `Authorization`, exactly as on an entry that has neither field. The token arrives in `Agent-Identity-Token`, and no `Bearer` precedes it.

**Why can't I find the field in the SDK?**

Neither `agent_token_header` nor `auth` is part of the SDK. Set the field as an extra field on the entry, or send plain JSON. The pages for the Python, TypeScript, Go, Java, PHP and Ruby SDKs explain extra fields.

**What if my SDK's page shows extra fields only at the top level of a request?**

Treat `mcp_servers` itself as the extra field and supply the full list:

```json
{
  "mcp_servers": [
    {
      "type": "url",
      "name": "tickets",
      "url": "https://mcp-gateway.example.com/tickets",
      "agent_token_header": {
        "audience": "https://mcp-gateway.example.com"
      }
    }
  ]
}
```

**Can the token come back in a tool result?**

It can. A plain echo, as in an MCP tool's error message, is replaced with `[agent token removed]`. A token that the MCP server splits up or re-encodes is not caught. The model can then read it, and so can any reader of the session's events, including the worker that runs the agent's shell and file tools.

**Is the vault secret replaced in the same way?**

No. A vault secret isn't removed from a tool result, even in the case of a simple echo.